**Automatic execution of tools from a locally running MCP server (Python)**

Tools on a local stdio Model Context Protocol (MCP) server have no URL, so they are reached through an MCP client that the application runs itself. Two pieces connect them to Claude. The Anthropic Python SDK's tool runner, `client.beta.messages.tool_runner()`, takes care of running tools without manual handling. Each MCP tool must first be turned into a Claude API tool, and `async_mcp_tool(tool, mcp_client)` from `anthropic.lib.tools.mcp` does that. Below, `client` is an `AsyncAnthropic()` instance and `tools_result` holds the server's tool list.

```python
runner = client.beta.messages.tool_runner(
    model="claude-opus-5-6",
    max_tokens=1024,
    messages=[{"role": "user", "content": "What tools do you have available?"}],
    tools=[async_mcp_tool(tool, mcp_client) for tool in tools_result.tools],
)
```